**Removing a completed Message Batch from the Claude API**

When a Message Batch in the Claude API is done processing and you want it removed, the Message Batches API offers a deletion call. Deletion is available only after processing has ended, so a running batch needs a cancellation before it can go. The call uses the HTTP `DELETE` method with the batch ID at the end of the path, and the beta API reference lists it as Delete a Message Batch:

```
DELETE /v1/messages/batches/{message_batch_id}
```